**Q: What can a buyer actually do on the storefront side of the ACME Tickets demo in anthropics/commerce-agents?**

The ACME Tickets storefront covers the path from choosing seats to checkout. It maps the room so a buyer can see where each tier sits, and it itemizes the all-in price, breaking it into parts such as face value and fees. When a buyer wants time to decide, it holds tickets on a timer that the server runs. It also stages checkout. Three more features appear on the page itself: a waitlist, a wallet and ticket transfers. The demo lives in `examples/entertainment/` of the anthropics/commerce-agents repository.